How does a furniture-catalog generator tell Anthropic that a retailer qualifies for storage the retailer controls? Its developer, who serves Claude through Amazon Bedrock, was about to email a screenshot of the retailer's name in Anthropic's list.

For Enterprise Frontier Safeguards (EFS), that statement is an attestation made while creating the end customer's user profile, the record that identifies the retailer to Anthropic. In the Python SDK it is a beta call that cites the eligibility list's `elst_` ID:

```python
import anthropic

client = anthropic.Anthropic()

profile = client.beta.user_profiles.create(
    name="Example Co",
    policy_attestations={
        "efs_edc_20261119": {
            "type": "list",
            "eligibility_list_id": "elst_011CZkZEw1jJdr7oATSiWoB2",
        },
    },
    betas=["platform-efs-attestation-2026-11-05"],
)

print(profile.id)
```

The list ID should be the newest one, in which the retailer was found. He stores the `uprof_` ID that comes back and pauses onboarding until Anthropic approves the profile.